Developers writing C++ against Zoom's Video SDK on a Linux machine, whether for video sessions, capturing raw audio and video, sharing screens, recording or real-time communication, have a dedicated Claude skill for that work. It ships inside the Zoom plugin, one of the partner-built plugins in Anthropic's knowledge-work-plugins repository on GitHub, and the skill's name is `video-sdk/linux`.